The Task 5 (Report Assembly) workflow, part of the initiating-coverage skill in the equity-research plugin of Anthropic's financial-services repository, sets counts for the visual material in the final initiation report. It tells Claude to embed every chart, all 25-35 of them, throughout the document. Tables get a similar rule: Claude is to extract and include every one, with 12-20 tables as the minimum. The charts come from Task 4 of the skill, and the financial tables are extracted from Excel.